**Q: My users need several things done in a fixed order, and a failure halfway through leaves a mess. Which skill pattern fits?**

Pattern 1, sequential workflow orchestration, from Anthropic's "The Complete Guide to Building Skills for Claude." The guide recommends it when users need multi-step processes in a specific order, and lists four key techniques:

- **Explicit step ordering**, so the sequence is written out.
- **Dependencies between steps**, such as the guide's onboarding example passing a `customer_id` from Step 1 into Step 3.
- **Validation at each stage.**
- **Rollback instructions for failures**, the technique that addresses your halfway-failure problem.

Like the guide's other four patterns, it is offered as a common approach that Anthropic has seen work well and not as a prescriptive template.